**Q: I've told Claude Code twice how to fix this function and it's still wrong. Surely I should keep correcting it, since it already has all the context?**

That context is part of the problem. After two failed corrections, the conversation contains two failed attempts that Claude keeps re-reading, and a third correction mostly adds to that pile. Running `/clear` to start over and then writing one new prompt works better almost every time.

Fold what you learned into that prompt, such as the detail Claude kept missing or the approach that turned out not to work. The rule of thumb in Claude Code is two failed corrections on the same thing, then `/clear` and a better prompt instead of a third try.